The performance-report skill in Anthropic's Marketing plugin gives four best practices for setting up and running a marketing test. Test one variable at a time for clean results. Define the success metric before launching. Calculate the required sample size before starting, and do not end tests early. Run each test for a minimum of one full business cycle, which is typically one week for B2B (business-to-business).